A relay server for a replication-planning browser extension reads Claude's raw server-sent events (SSE). Its author expected status text to arrive in word fragments, so he wrote a buffer that glues pieces together and guesses where sentences end.

Thinking titles don't need that buffer. These short status lines, a Messages API beta, are enabled on a streamed request with `thinking.display` set to `"titles"` and the `thinking-display-titles-2026-12-01` header. Each title comes as its own `thinking_delta` event and ends in a newline:

```sse
event: content_block_delta
data: {"type":"content_block_delta","index":0,"delta":{"type":"thinking_delta","thinking":"Outlining the provisioning and replication setup step.\n"}}
```

The extension should display the latest title, replacing the one before it. Some events carry an empty string, as in `"thinking":""`. Skip those, so the current title stays on screen until the next non-empty one arrives.